The Fusion exception is the one narrow exception to the write guard of Claude for Manufacturing, the rule that otherwise keeps skills from writing to Fusion and the other listed systems without a granted write path. It applies to `design-space-explore` and to the design step of `rfq-to-quote`. Those two create new documents, namely variants and an estimating model, and never modify an existing one. The plugin's `approval-gates.md` file says this is not a write to a record.